**Confirming that VS Code found a skill**

Before asking the agent to use a new Agent Skill, it helps to verify that VS Code with GitHub Copilot has found it. A skill named `roll-dice` should show up among the available skills. When it is missing, the user checks that the file sits at `.agents/skills/roll-dice/SKILL.md`, measured from the root of the project. The list used for this check comes from entering `/skills` in the Copilot Chat panel.